Starting Claude Code from within a session's worktree directory, rather than from the repository's main checkout, can get the worktree refused or keep a resumed session from re-entering it. A worktree is an isolated git checkout with its own branch, and in this case it can stay as it is without recreation. Move to the main checkout and start Claude Code there. The messages that signal this situation say `Run the resume from the project checkout` or `launch from the parent checkout`.